# Questions and answers: sending a plugin the version it already serves

These questions concern `POST /v1/organizations/plugins/{plugin_id}` in the Plugins API for Claude Enterprise organizations. The endpoint sets the served version of an organization-owned plugin, meaning the version that members receive. A *pinned* plugin stores new uploads without serving them until someone chooses them.

**Is passing the current version harmless on an unpinned plugin?**
No. Every successful request pins the plugin, this one included. Later uploads then stop being served automatically.

**Can I unpin afterwards?**
Neither the API nor claude.ai can unpin a pinned plugin.

**Can I send `latest` so that the plugin follows uploads again?**
That returns `400`. The body has to be exactly `{"served_version_id": "pluginver_..."}`. A missing or `null` value, a value without the `pluginver_` prefix, or any additional field also returns `400`. An ID that is not a version of this plugin returns `404`.

**What happens if the plugin is already pinned to that version and no version is waiting?**
No field changes, no event is recorded, and the version's content scan is not checked. One effect remains: the pin is now set through the API, and no field reveals that.

**Why does it matter that the API set the pin?**
From that point, saves in claude.ai do not change the served version. That lasts until someone chooses a version in claude.ai or a publish into the plugin goes through. The plugin remains pinned in both cases.

**What if a newer version is waiting for its content scan?**
A successful request cancels the wait. The waiting version stays stored, and members get it only if someone chooses it.